Picture an agent that asks for an order's status and then waits while your code looks the order up. Claude Managed Agents (beta) handles this exchange with a pair of events: the request goes out as `agent.custom_tool_use`, and the agent holds until the corresponding `user.custom_tool_result` comes back. The code that answers can be a self-hosted sandbox worker. Tools that work this way, with the logic running in your code, are called custom tools.